Hoping to get by with one provider block, a developer of a restaurant-ordering assistant signs in with organization admin rights and then adds the ID of the kitchen team's workspace, expecting Terraform to act there.

The Anthropic Terraform provider (in beta) doesn't allow that on the Claude API. A `provider "anthropic"` block using an organization-level credential, such as an `org:admin` login, can't set `workspace_id`. There is one exception, starting with provider 0.2.0: an API key that isn't scoped to a workspace acts in the workspace that `workspace_id` names. An Admin API key doesn't qualify for this exception.

The developer should drop `workspace_id` from the block that uses the admin login. The assistant's Claude Managed Agents resources then go through a separate block whose credential acts in one workspace, for example a plain `ant auth login`.